Whether Anthropic stores an organization's Claude Desktop conversations has no single answer under the Enterprise Admin Console, because the choice of inference provider decides it. Conversations are sent to Anthropic when that provider is Claude Platform on AWS or Claude Models on Google Cloud (Anthropic managed). Anthropic acts as an independent processor for Microsoft, operating the Claude models and handling conversation data, when the provider is Microsoft Foundry. The content in question covers prompts, model responses, and tool inputs and outputs, which the provider receives. Configured connectors receive the tool calls.